**Q: Zoom Contact Center agent statuses: which scopes for get, create, update, delete?**

The resource name to look for is `system_status`. The granular scopes reference in the Zoom plugin (part of Anthropic's knowledge-work-plugins repository) groups these endpoints under Agent Statuses but calls the object a "system status," and it gives each operation its own OAuth scope:

| Operation | Scope |
|---|---|
| Get a system status | `contact_center:read:system_status:admin` |
| Create a system status | `contact_center:write:system_status:admin` |
| Update a system status | `contact_center:update:system_status:admin` |
| Delete a system status | `contact_center:delete:system_status:admin` |

Creation maps to the write action, and changing an existing status maps to update. Listing statuses uses a different scope from these four.